Ongoing access after a retirement was something researchers could request in February 2026. The route was the External Researcher Access Program, named in the February 19, 2026 retirement of two models. One of them was Claude Haiku 3.5. For the other, every request began returning an error and Anthropic recommended Claude Sonnet 4.6 as the upgrade. That model was Claude Sonnet 3.7, with the ID `claude-3-7-sonnet-20250219`.